A public library system runs a Claude agent that fills in missing subject headings for decades of old catalog records. It also reruns a test set after each prompt change. Nobody sits at a screen for either job. The developer has time for two cost fixes this month and doesn't want worse headings.

Take the two largest free levers, meaning changes that cut spend without touching quality. For unattended agent work, prompt caching comes first and the Batch API second.

Both library jobs match the typical batch cases on Claude Platform. Filling in old records is a backfill, and the test set is an evaluation run. Scheduled jobs, such as a recurring run of an issue-triage agent, are the third common case. The Batch API takes 50% off every token, cached ones included, with results arriving within 24 hours. It does not combine with fast mode, message threads, or Claude Managed Agents sessions.